Two zoomgov.com hosts are involved when the Zoom Meeting SDK for Web's full-page Client View is configured for Zoom for Government: `source.zoomgov.com` for the library location and `www.zoomgov.com` as the web endpoint. Following the Zoom plugin's web reference in Anthropic's knowledge-work-plugins repository, the library URL and `'/av'` go to `ZoomMtg.setZoomJSLib`, while the endpoint is passed as `webEndpoint` to `ZoomMtg.init`.

```javascript
// Client View, Zoom for Government
ZoomMtg.setZoomJSLib('https://source.zoomgov.com/{VERSION}/lib', '/av');
ZoomMtg.init({
  webEndpoint: 'www.zoomgov.com',
});
```